**Q: Odd thing with our Claude Desktop status line: Claude finishes answering, the cost doesn't move, and a few seconds later it jumps. My script also seems to fire twice. Is that a bug?**

That is expected behavior. Claude Desktop on third-party (3P) runs the status line program both when Claude finishes a turn and when the turn's result arrives. The result is what closes the turn, and Claude Desktop doesn't add the turn to the session cost until it arrives.

The result can come seconds after Claude's answer ends, for example when a Stop hook runs first. In that case the program can run twice for the same turn, and the `cost` in the first run's JSON input may not include the turn yet. The estimate in `cost.total_cost_usd` is sent only while `inferenceModelPricingEnabled` is on and the session has an estimate.